**Customer picked their test org by accident when linking**

*They linked our Claude Platform user profile to the wrong Anthropic organization. Will opening the link again and picking the right one overwrite it?*

It won't. A user profile links to one organization, so the Verification Portal refuses with **This partner profile is already linked to a different organization** and leaves the existing link in place.

The fix has two steps, in order. First, an admin or owner of the organization that is currently linked, the test organization here, unlinks the profile under **Linked accounts** in the portal. Then you create a new enrollment link and send it to the customer, whose admin or owner links the profile to the intended organization.